# Decision guide: is demand-draft the right skill, and in what posture?

The demand-draft skill (`/demand-draft`) belongs to the litigation-legal plugin in anthropics/claude-for-legal. Three questions settle whether and how it applies.

**Are you sending a demand or receiving one?**
Demand-draft fits when you want to say "draft the demand" or "write the [type] letter", or when a finished demand intake is ready to become a sendable draft. It runs a privilege / FRE 408 / waiver / admission checklist first (FRE 408 is the federal settlement-communication rule), then delivers a .docx draft, a post-send checklist and an offer to create a matter. In-house defense practitioners who receive demand letters more often than they send them are routed to `demand-received`, the skill that handles inbound triage.

**Is the intake complete?**
The skill loads `~/.claude/plugins/config/claude-for-legal/litigation-legal/demand-letters/[slug]/intake.md` first. A missing file means Claude is to refuse, and so does an empty strategic block when the demand is material. After the intake, it reads the plugin's `CLAUDE.md` in `~/.claude/plugins/config/claude-for-legal/litigation-legal/` for demand-letter practice, house style and the seed-doc table.

**What does `## Side` say in your practice profile?**

| Side | What the skill does |
|---|---|
| Plaintiff / claimant | This is the default. Tone, consequence language and relief demanded follow the plaintiff-side playbook. |
| Defense / respondent | It confirms the posture before drafting. A defense practitioner may be sending a counter-demand, a demand for contribution or a demand in an unrelated matter. |
| Both / varies | It asks which posture applies for each draft, because tone and default signer may differ. |